**Case study: one group direct message under Claude Tag read-only mode**

Four engineers talk to Claude in a Slack group direct message. Their company, a Claude Enterprise organization, uses the beta Claude Tag API and has turned on read-only mode, which refuses many manual changes in claude.ai and Slack. Group direct messages get unusual treatment in these rules.

**Rewriting the instructions.** One engineer edits `instructions` from Slack, and the edit succeeds. Slack on a group direct message is the only place where manual changes to `instructions` or `model` pass. The same edit in claude.ai, or on a channel, a workspace, or the Slack defaults (Claude Tag's **Slack** page in claude.ai), is refused. An allowed edit can replace a value written earlier through the API, since the later change wins.

**Other settings.** Changing `reply_mode` works. Changing `enabled` or `guest_policy` does not, with no exception. `environment_id` changes only when the purpose is to start or stop using a self-hosted runner pool.

**Adding repository access.** The group wants an ordinary Bundle, a set of access for Claude that is neither the on-call Bundle nor a channel's own. Attaching or detaching it on a group direct message is refused, as on a channel or workspace, and it can't be deleted while attached to one of those. Attaching it elsewhere, such as on the Slack defaults, would be allowed.

**Asking the platform team.** They can't help through the API, which can't attach a Bundle to a group direct message in either state of the mode. Disconnecting a workspace or Grid and refused setting changes on the Slack defaults share that limit. An organization owner must turn the mode off first, and while it is off, people can replace any setting or Bundle attachment.